Advolve widened the scope of its advertising platform after its first work on static creative assets and copywriting. Co-founder João Sobreira said in Anthropic's case study: “Then, we expanded to automate the entire cross-platform campaign configuration, deployment, and optimization, using machine learning to allocate budgets dynamically across platforms and adapt content for the best return on ad spend.” Advolve uses Claude as the central orchestrator of that platform.